"If we let the newer model think less, won't it miss more bugs than the old one did at full stretch?" A quality assurance lead asks this before changing the tool that reviews her team's pull requests.

In Deloitte's code review evaluation, the answer was no. Claude Opus 5.5 caught 72% of known bugs at its lowest effort setting, while Claude Opus 5 caught 56% at high effort. Effort is the setting that determines how much a model reasons, checks and explores before it answers, and more effort often means more tokens. These numbers are Deloitte's own, reported in Anthropic's article "How to evaluate new models: four best practices from six teams." The article's advice is to re-test every effort level when a new model lands, so she would run her own known-bug cases across the settings.